Baseline per-rep scores, the results of each repeated eval run on the unmodified Claude-powered app, indicate whether a hill-climb can recognize a real improvement. Hill-climbing is the loop of editing the app and re-running a fixed eval. If those scores swing widely, an apparent "win" cannot be separated from variance. The fix is to raise the number of reps or pick a calmer slice (subset) of the eval rather than chase noise.